Four thousand online shops generate product descriptions through one marketing tool built on the Claude API. The tool's lead developer worries about a single bad account: if one shop misuses the generator, what happens to the other 3,999?

The worry is justified. Anthropic ties every request to the calling organization, and the shops are end customers whose traffic arrives under it. Without user profiles, one end customer's usage can lead to a restriction or a ban on the whole organization.

User profiles address that risk on Claude Platform. The developer creates a user profile for each shop, receives an opaque ID from Anthropic, and sends that ID with every request made for the shop. A restriction or a ban can then apply to one user profile instead of the entire organization.